Lena leads a revenue team with years of recorded sales calls, and she wonders which part of her brand tool actually reads those transcripts and which part checks finished work.

In Tribe AI's Brand Voice plugin for Claude Cowork, those jobs belong to agents, the components that handle heavy autonomous work. The `agents/` directory holds five of them, one file each:

- `discover-brand.md` is the autonomous platform search agent.
- `content-generation.md` handles brand-aligned content creation.
- `conversation-analysis.md` handles sales call transcript analysis.
- `document-analysis.md` handles brand document parsing.
- `quality-assurance.md` runs the compliance and open questions audit.

Lena's transcripts fall to `conversation-analysis.md`, and the audit falls to `quality-assurance.md`. The other three cover searching platforms, parsing brand documents and writing content.